**I've got a pile of client matters set up in the employment-legal plugin. How do I see them all at once and tell which one I'm currently working in?**

Run the `list` subcommand of the matter-workspace skill, part of the employment-legal plugin in Anthropic's claude-for-legal GitHub repository:

```
/employment-legal:matter-workspace list
```

The skill tells Claude to enumerate `matters/*/matter.md`, read each file's front-matter or first few lines to extract the status, and print a table with six columns: Slug, Client, Matter type, Status, Opened and Active. A slug is the matter's short lowercase, hyphenated name. The currently active matter is marked with `*`. If any closed matters exist in `_archived/*`, they appear under a separate "Archived" heading.